`control` and `action` are fields on Security posture activities in the Activity Feed of Anthropic's Compliance API. The first identifies a security control, and the second says what changed in its attestation. Code that consumes these activities should pass through any undocumented value of `control`, `action`, or another field. It should also ignore fields that it does not expect, and handle a missing key and a `null` value in the same way.